Will a retry on a different model fail, or cost extra input, because the history holds Claude Fable 5.2 reasoning that the new model can't read? It won't fail, and that reasoning isn't charged as input. The same is true when a router or a classifier refusal fallback causes the change of model. Claude Fable 5 is one such destination. In each case the API drops the Claude Fable 5.2 thinking blocks that the receiving model can't read.